A copywriter working on a museum audio-guide assistant polishes one tool's wording from "Find an exhibit" to "Find an exhibit by room or artist". The change ships while visitors are mid-tour, and open chats on Claude Fable 5.1 start reporting `prefix_binding_mismatch`.

Preserved thinking on the Claude API explains it. A replayed `thinking` block has to pass the prefix check, which asks whether the conversation before that block is unchanged. Tools count as full definitions: name, description and `input_schema`. One reworded description therefore invalidates every thinking block minted before the change, and the finding carries `pattern=tool_schema_changed`.

The guide should freeze each tool's text for the life of a conversation, so the new wording reaches only tours that start afterwards. For a tour already under way, the `inline-tools-2026-09-15` beta allows appending a `tool_addition` that carries the new definition.